A continuous improvement lead asks how the plant's ERP and MES could be connected. She knows the answers sit with different colleagues, and a long form would stall for weeks. The custom-connector skill in the Claude for Manufacturing plugin tells Claude to include three first questions in its reply to such a planning request, each labelled with who answers it. The wording is "Three, not a questionnaire." In the skill's example, the ERP administrator is asked about version, hosting, and whether the licence includes API access. The MES developer is asked where the data lives and whether hours are measured or backflushed. The person asking gets the third question: what the data is for and how fresh it must be. With those labels, the lead can forward two questions to the named roles and answer the last one herself.